**Q: Quick check from someone who reads credit docs a lot: the demo analyst note in Anthropic's knowledge wiki example gives two EBITDA numbers for Squarespace in the same year. That's a definition difference, right, not a typo?**

Right. The note, a synthetic document in the example data of the anthropics/claude-quickstarts knowledge wiki quickstart, attributes to the fictional Example Capital Research an estimate of roughly $252M FY2023 Consolidated EBITDA on the Credit Agreement definition, and gives Squarespace's reported adjusted EBITDA for FY2023 as $235.4M. According to the note, the Credit Agreement definition permits addbacks beyond the company's own non-GAAP measure: transaction costs, changes in deferred revenue, and other items management treats as non-recurring. That is how one fiscal year can carry two different EBITDA figures.